Several add-ons on Yuki's machine send their own small questions to a model, and one keeps getting odd answers. Rather than add print statements to code she didn't write, she wants one place to see what they send.

In Claude Code, a mod inspects or changes other mods' model requests by hooking the `model.complete` event. For a request with a text `prompt` and no `tools` or `from` option, the event `e` carries the text in these fields:

- `e.prompt` is always a string. If the caller passed an array of blocks, it is their text concatenated in order.
- `e.system` is a string built the same way, or absent when the caller passed no `system`.
- `e.promptBlocks` and `e.systemBlocks` are the caller's arrays, each present when the caller passed an array for that field.

Her JavaScript hook logs such a prompt and passes the event on:

```javascript
on('model.complete', async ($, e, next) => {
  $.ui.log('prompt: ' + e.prompt)
  return next(e)
})
```